**Troubleshooting hook failures in the Claude Agent SDK**

These entries cover hook callbacks and the matcher option that blocks an action on failure: `onFailure: "block"` in TypeScript Agent SDK v0.3.317 or later, `on_failure="block"` in Python Agent SDK v0.2.177 or later.

**A warning tagged `hook_callback_failed` appeared and the tool call continued.** This is the default on most events. The callback threw or returned invalid output, your app got an `SDKInformationalMessage`, and a `PreToolUse` call went on to ordinary permission handling. In Python the tag is in `SystemMessage.data`. Set `"block"` if the call should have stopped.

**`"block"` is set, the check hit an error, and nothing was blocked.** Look for a handler that swallows the exception and returns `{}`. That reply isn't a failure. Let the error escape from the guard.

**A `PermissionRequest` hook failed but didn't block.** The block is effective only when it arrives ahead of the answer from your `canUseTool` callback.

**The query fails at startup with `does not honor`.** Your Claude Code doesn't support the option, and no prompt was sent. Update Claude Code, or drop the option.

**The query fails at startup with `did not register your hooks`.** The session was already running and didn't register your hooks, so again no prompt went out. Begin a new session.

**You can't tell whether blocking works.** On a `PreToolUse` hook with a `Bash` matcher, raise an error on purpose and ask Claude for a Bash command. A working setup produces a tool result containing `failed; blocking because onFailure is "block"`. Claude never sees the message from your exception.